**`$.ui.blit` in Claude Code mods**

`$.ui.blit` repaints a `Raster`, the terminal's grid of colored cells, that is already on screen, which is how a Claude Code mod animates one. The call takes the pane's `id` as `requestId`, the `Raster`'s `key`, the same `columns` and `rows` as before, and new `cells`. Only that element is repainted, and the mod's `ui.render` hook does not run again. In this JavaScript example, `cellsOf` is the mod's own helper that packs rows into the base64 cell string:

```javascript
$.ui.blit({ requestId: 'heat', key: 'grid', columns: 3, rows: 2, cells: cellsOf(newRows) })
```